A developer at an outdoor gear retailer has a shopping assistant working on her laptop. Before customers use it, she wants tests showing that it behaves well, and she is unsure how to structure them.

The `commerce-evals` skill addresses this. It belongs to commerce-builder, a Claude Code plugin in the GitHub repository anthropics/commerce-agents. The skill covers authoring and running behavioral evals for a shopping or merchant agent: the case shape, authoring rules, code graders and judges, the run pattern, and poisoned fixtures. It is meant to load when someone is writing eval cases or rubrics, or deciding how a suite runs. The plugin's skills load when a conversation matches their description, so she installs the plugin and describes her task:

```bash
claude plugin marketplace add anthropics/commerce-agents
claude plugin install commerce-builder@claude-commerce-agents
```